An engineering manager named Oluwaseun is planning a Zoom integration for a logistics firm, and his team keeps debating hosting and alerts before anyone has agreed on what they're building. He needs a sequence for the decisions.

The Zoom plugin for Claude sets out a four-step lifecycle order in its `general` skill's preflight runbook:

1. Pick the product path: `REST`, `Meeting SDK`, `Video SDK`, `Apps SDK`, `Phone`, `Contact Center`, etc.
2. Map the auth flow and required scopes.
3. Define the event model, `webhooks` or `websockets`, and the correlation IDs.
4. Validate the deployment model and operational monitoring requirements.

By this order, the hosting and alerting debate is step four. Oluwaseun sets it aside and opens the next planning meeting with the choice of product path, followed by authentication and then events.